`ANTHROPIC_API_KEY` is the required environment variable for the research-agent container in Anthropic's claude-cookbooks hosting example (`claude_agent_sdk/hosting/`). Among the optional variables are `MODEL`, whose default is `claude-sonnet-5-5`, and `CLAUDE_CONFIG_DIR`, whose default is `/data`. That directory is the one to mount for persistence.

```
Required env: ANTHROPIC_API_KEY
Optional env: MODEL (default: claude-sonnet-5-5),
              CLAUDE_CONFIG_DIR (default: /data — mount this for persistence),
```